# Decision guide: Claude Doc, Design pages or Word file?

The `k12-lesson-differentiation` skill in Anthropic's k12-teacher-skills repository has Claude turn each document of a tiered lesson into one of two things: a Claude Doc, or Design pages placed on a Design canvas. A Word file is the fallback. The questions below reproduce its rules.

**Does layout matter?** The document's needs decide, and its name does not. If element placement, spacing, font size or blank space matter, or if it has to print exactly as laid out, it becomes Design pages. If exact format and style make no difference to its reader, it becomes a Claude Doc.

**Who uses it?** A tier worksheet is written on by students, so it is Design pages. The teacher plan is read by an adult, so it is a Claude Doc.

**Is Claude Docs functionality available?** If it is not, every document, the teacher plan included, becomes Design pages.

**Still unsure?** The skill says: "When uncertain, go with Design pages."

**Is a canvas needed?** Only if at least one document became Design pages. Claude then creates it from the Design type with just the lesson title and follows the instructions that the Design type returns.

**Is the canvas refusing to cooperate?** Reading and writing canvas data may require a second tool, and Claude loads it before deciding that it cannot write. If creating or writing still fails, every document is produced as a Word file using `rendering/docx.md`, with no mention of a canvas.

**Does the document contain a math figure?** The format chosen determines the file type. A Design artboard, meaning one printed page on the canvas, receives the figure as an `<svg>` element. A Claude Doc accepts an uploaded picture and not pasted SVG, and because an uploaded SVG drops out of the Doc's Word and PDF exports, Claude saves a PNG for it.